**People keep saying "local" and "remote" validation when talking about Claude structured outputs in Java. I'm new, so what's the difference?**

They differ in who checks the JSON schema and when. Local validation belongs to the Claude Java SDK: `outputConfig(Class<T>)` checks the schema derived from your class, and no request is sent for that. Remote validation belongs to the Claude API, which validates the JSON schema once it receives your request.

The local check has an off switch. Passing `JsonSchemaLocalValidation.NO` as the second argument to `outputConfig` disables it, which is meant for compatibility issues. The two checks can disagree: with an outdated SDK version, local validation might reject a schema that remote validation accepts.